**Why a page of 20 rows may hold fewer than 20 users**

Page size in the Claude Enterprise per-user token report counts rows, not people. A row is one combination of user, time bucket and dimension, so splitting results with `bucket_width` or `group_by[]` lets one user fill multiple slots. The default is 20 rows, and anything from 1 to 1000 is allowed. To continue, copy `next_page` from the response and send it back as the opaque cursor `page`. On the legacy Claude API endpoint `GET /v1/organizations/analytics/user_usage_report`, the page size parameter is `limit`.